**Always ask** is a permission you can set for an individual connector tool in Claude, on that connector's **Permissions** tab. Connectors are the links to apps such as Gmail or Slack. With **Always ask** enabled, Claude is built to check with you before each use of the tool, though there are exceptions. The option isn't available on every account, and on Team and Enterprise plans your organization's settings take priority.